**The agent's turn on an ending notice**

The agent's turn on an ending notice is the step that usually follows the end of a dynamic workflow run in Claude Managed Agents (beta), and the session normally stays `running` until that turn is through. A run's end therefore doesn't usually bring `idle` with it. There are exceptions. An idle with `requires_action` or `retries_exhausted` can arrive ahead of the turn, and either an interrupt from the client or the session's budget can hold the notice back.